**Every request we bill to one customer is refused, even on the first of the month, and they never saw a cap alert. Ideas?**

Ask whether their spend cap for your app is $0 USD. In Linked billing (beta) on Claude Platform, $0 is the smallest cap allowed. It refuses every request from the app, and it's the one cap value that sends no cap emails. With any other cap, Anthropic emails the customer's Admin and Billing members at 80 percent and again at the cap, though delivery isn't guaranteed.

If zero is the cause, they can enter a higher amount. The Console takes whole dollars and has no practical maximum once your app is live. Also have them check their **Monthly spend limit** and credit, which produce the same `linked_organization_spend_limit_reached` error.